**Q: Validation error on my MCP connector request. Beta flag is set, `mcp_servers` has the URL and name, and `tools` holds only my own functions. What's missing?**

The toolset entry is missing. For the MCP connector (beta `mcp-client-2025-11-20`) in the Claude Messages API, `mcp_servers` and `tools` are required together. The first defines how to reach the remote MCP server, and the second must include an `mcp_toolset` entry that references that server by name. A request that lists a server and omits the toolset is rejected as a validation error.

Add this object to your `tools` array:

```json
{"type": "mcp_toolset", "mcp_server_name": "<server-name>"}
```

Replace the placeholder with the exact `name` you gave the server in `mcp_servers`.